**When you keep sending Claude the same request**

If you tag @Claude every week with an identical ask, the task is a candidate for scheduling. The same goes for any work that ought to repeat on a timetable you pick, whether that is a report drawn weekly from your team's tools or a check each day that speaks up only if attention is needed. Claude Tag handles this with a routine, a task you describe one time and Claude then repeats on schedule.